# Where Transcripts and Safety Cases live in an EFS bucket

Enterprise Frontier Safeguards (EFS), a beta feature, offers customer-owned storage: a workspace's Sealed Safety Data is kept in a bucket in your own cloud account. That bucket can also receive the workspace's Transcripts and Safety Cases. The two travel as a pair. They land in one bucket, and there is no way to take Transcripts while leaving Safety Cases elsewhere, or the reverse. Setting this up has two stages: confirm that the bucket is able to receive them, then select it for the workspace.

On Claude Platform, each kind of file sits under a prefix of its own:

| Prefix | Contents | Writer |
| --- | --- | --- |
| `transcripts/` | Transcripts | Anthropic |
| `review-cases/`, `review-summaries/`, `review-notices/` | Safety Case files | Anthropic |
| `review-responses/` | Your team's responses | Your team |

The last row differs from the others. Objects under `review-responses/` come from your own people, and none of Anthropic's roles is able to write, change, or delete them. Anthropic does read responses, though, so encryption matters. In an Amazon S3 bucket, a response has to be written with the bucket's default encryption, since one encrypted under a different KMS key is unreadable to Anthropic. The people who write responses need `s3:PutObject` on `review-responses/*` and `kms:GenerateDataKey` on the key, on top of their read permissions.

None of these files stays forever. The setup file, which the Claude Console's **Connect storage** dialog provides, contains lifecycle rules. Those rules expire Transcripts, Safety Case files, and responses alike, each after the number of days set for that kind of file.